On his first week at a regional insurer, an analyst inherited a Dataiku project that someone else had built. He could not tell which datasets fed which recipes, and he wished the agent he worked with could look through the project for him.

Dataiku Headless, a plugin made by Dataiku and listed in the Claude plugin marketplace, is meant for that connection. According to its listing, it connects an agent to Dataiku so that the agent can inspect five kinds of things: projects, datasets, recipes, ML, and agents. The agent does this inspection through typed MCP tools that the plugin provides.

For the analyst, the datasets and recipes he was puzzling over are both on that list, along with the project that holds them, so an agent with Dataiku Headless connected has tools for examining each one.